The Archive a Memory Store endpoint for Claude Managed Agents on Amazon Bedrock, a beta API, answers a successful request with a memory store object. Its example 200 response has eleven top-level fields, and `type` is `"memory_store"`:

```json
{
  "id": "memstore_01Wf3kQ8tZxB2mVr7HcJ4aNd",
  "archived_at": null,
  "backend": {
    "type": "managed"
  },
  "created_at": "2026-03-15T10:00:00Z",
  "created_by": {
    "arn": "arn:aws:iam::111122223333:role/ExampleRole",
    "role_id": "AROAEXAMPLEID",
    "type": "role_actor"
  },
  "description": "Per-user preferences and project context.",
  "metadata": {},
  "name": "User Preferences",
  "resource_arn": null,
  "type": "memory_store",
  "updated_at": "2026-03-15T10:00:00Z"
}
```

A memory store is a named container for agent memories.